`histchars`, `INPUTRC`, `HISTFILE`, and `TERMINFO` configure the shell behind the worker's `bash` tool in a custom sandbox image for a self-hosted Claude Managed Agents server. Set them in the Dockerfile, ahead of any `USER` line:

```dockerfile
ENV histchars=
RUN printf '\nset disable-completion on\n' >> /etc/inputrc
ENV INPUTRC=/etc/inputrc TERMINFO=/etc/terminfo HISTFILE=/dev/null
RUN test -r /etc/terminfo/d/dumb
```

An empty `histchars` stops `!` from referring to command history, the `INPUTRC` file turns completion off, and `HISTFILE=/dev/null` means no history file is read or written. The `TERMINFO` path shown is the one for Alpine with `bash` installed.